Ask first what is undocumented, the parameter or the whole endpoint, because the Anthropic PHP SDK answers each case differently. When it is a query parameter, body parameter or header, attach it to your usual call, on any endpoint, with `extraQueryParams`, `extraBodyParams` or `extraHeaders` inside `RequestOptions::with()`. When it is the endpoint, and you want to hold on to authentication, retries and the client's other features, send the call with `$client->request(...)`:

```php
$response = $client->request(
    method: 'post',
    path: '/undocumented/endpoint',
    query: ['dog' => 'woof'],
    headers: ['useful-header' => 'interesting-value'],
    body: ['hello' => 'world']
);
```